**A model choice that reaches sessions already running**

Picking a default model for a Slack channel in Claude Tag concerns running sessions as well as new ones. The choice can be a specific model ID or a line such as `opus`, and the organization must be able to use it with Claude Tag. The API tests it at write time only, so a later change to the model isn't reflected in responses, which keep showing the stored value. The setting is `model` in the beta Claude Tag API for Claude Enterprise organizations.